**Log says `cannot downgrade`. Now what?**

*Saw this while redeploying our previous self-hosted Claude Managed Agents release. Should I keep going?*

Stop the redeploy there and switch to restoring a database backup, the method for an old release that refuses the migrated database. A refusal leaves the database unchanged, so restoring is still open to you, though it loses everything written since the backup started.

How you meet the message depends on the platform:

* **Kubernetes:** it shows up in the migration log, read with `kubectl -n cma-server logs job/$server-migrate`, where `$server` is the server Deployment's name. Wait until Helm fails, skip the remaining redeploy steps, then restore.
* **Docker Compose:** when `docker compose up --build -d` fails, run `docker compose logs` and look for it.